Three teammates at a weekend hackathon are planning a board-game rules assistant. They want to run sample code from the Claude Platform documentation first, and one of them has begun pasting a secret into every snippet.

The pasting can stop. Set the `ANTHROPIC_API_KEY` environment variable to a Developer API key, the secret created in the Claude Console. SDK samples, CLI samples and cURL samples that send the `x-api-key` header all read that variable and run with no other edit.

The key's scope adds one condition. A key scoped to the organization works in several workspaces, so every Claude API sample run with it must also name a workspace, using the `anthropic-workspace-id` header. cURL samples built on CLI sign-in are a separate case: their `Authorization` line has to be changed to `Authorization: Bearer $ANTHROPIC_API_KEY`.